A systems administrator has a fresh copy of the Computer Use Demo code on a Windows laptop, and his colleague has one on Linux. Both need a working environment before they edit anything.

The CONTRIBUTING.md for the Computer Use Demo in anthropics/claude-quickstarts gives three setup steps. First, create a Python virtual environment and activate it. Only the activation command differs between their machines:

```bash
python -m venv .venv
source .venv/bin/activate  # On Unix
# or
.venv\Scripts\activate  # On Windows
```

Second, install the development dependencies:

```bash
pip install -r dev-requirements.txt
```

Third, install the pre-commit hooks:

```bash
pre-commit install
```

The project uses Pre-commit for automated checks before commits, and passing those hooks is one of the checks in its pull request process. After activation, the administrator and his colleague run the second and third steps identically.